The code execution tool in the Anthropic API, which lets Claude run Python in an isolated Docker container, is not limited to one run. Claude can execute code multiple times during a single conversation, and also within a single response, building up its analysis iteratively. Every execution cycle includes the code and its results. Those results are captured, and Claude interprets them to produce the final response.